**Claude Tag settings audits at three scales**

A settings audit reads Claude's Slack configuration through the Claude Tag API (beta, Claude Enterprise only). It suits jobs of different sizes. The narrowest is a single channel where you can't tell why Claude behaves as it does. A second centers on one sensitive system: you need to know where access to it is attached, which means tracing Bundles, the named sets of access such as connectors and repositories. The widest is a report on how Claude is configured in every channel.